A junior developer at a travel booking company is filling in a deployment variable for a script that changes the team's encryption key settings for Claude on Google Cloud's Agent Platform. She has two identifiers for the project in her notes, a project ID and a long run of digits, and doesn't know which belongs in the URL.

The digits belong there. The script calls the Claude API beta endpoint Update Google-Managed Project Data Controls, whose path parameter `project_number` is a string holding the Google Cloud project's number, such as `123456789012`, not its project ID.

```bash
PROJECT_NUMBER=123456789012

curl https://api.anthropic.com/v1/organizations/providers/google/projects/$PROJECT_NUMBER/data_controls \
    -H 'Content-Type: application/json' \
    -H 'anthropic-version: 2026-10-21' \
    -H 'anthropic-beta: google-managed-data-controls-2026-09-01' \
    -H "Authorization: Bearer $ANTHROPIC_API_KEY" \
    -d '{"cmek": {"type": "enabled", "external_key_ids": {"eu": "ekey_01SDCCSbTxrXDpWc1phhtcfK"}}}'
```

The number must be that of a project her organization has proved it owns.